**Is Zingage just a chatbot for home care agencies?**

No. "We're not integrating a chatbot," Zingage CEO Victor Hunt said in Anthropic's case study. "We're deploying agents that take consequential action in production systems." The Claude-powered platform takes irreversible actions: it updates medical records, commits caregivers to shifts, and flags potential abuse incidents. It also handles protected health information and operates under HIPAA requirements. The case study calls this a zero-defect environment and says that healthcare raised the bar for what Zingage needed from its underlying model.